Claude Tag gives an organization three decisions for each individual channel that Claude is added to: what Claude works on, how often it chimes in, and how much it can do on its own. The choices are made channel by channel in a team workspace like Slack. Claude Tag is available for Team and Enterprise accounts.